**Post-incident review: a missed inventory sync on Claude Managed Agents**

*What happened.* A weekly inventory sync, run as a multiagent session on Claude Managed Agents, did not start. When an engineer launched it by hand, a command-line tool inside the agent's sandbox failed to authenticate.

*Finding 1: the team's own scheduler host was down.* Claude Managed Agents gained scheduled deployments on June 9, 2026. A scheduled deployment runs sessions on a cron schedule, so the team has no scheduler to operate. Action: move the weekly trigger to a scheduled deployment.

*Finding 2: the tool's token was missing from the environment.* On the same date, Managed Agents vaults gained environment variable credentials. They securely inject secrets into the agent's sandbox for CLIs, SDKs, and other services that authenticate through environment variables. Action: store the token in a vault as this credential type.

*Finding 3: logs could not be traced to a thread.* The webhook handler recorded `session.thread_*` events without noting their origin. On June 9, 2026, those events gained `session_thread_id`, which identifies the multiagent thread that triggered the event. Action: write that field into every log line.

*Finding 4: nobody could see queued work.* A related job uses a self-hosted sandbox on Claude Platform on AWS. The endpoint below lists the pending work for such a sandbox:

```
GET /v1/environments/{id}/work
```

It became available on Claude Platform on AWS on June 10, 2026, and the `GetEnvironment` IAM action authorizes it. Action: grant that action to the monitoring role and chart the list.